**Finance wants a per-person cap on Claude Tag and a chargeback report by employee. Can we do either?**

The chargeback is possible on Enterprise, but the cap is not. Spend limits for Claude Tag (Claude working in your Slack channels) exist per organization and per channel, and work in channels and group DMs bills to the organization's balance. The one per-person limit is built in: it applies to one-to-one DMs from people who haven't connected a Claude account.

For billing back by user on an Enterprise plan, use the Analytics API's cost endpoint and group by `claude_tag_user_id` to get per-user rows. If team-level budgets would satisfy finance, map each channel to a team so that per-channel limits act as team budgets.